In a multi-turn chat built on the Claude Messages API, the message history gets longer with every turn, and the end of the cached prefix needs to move with it. The system can handle that itself: it sets the cache breakpoint on the last cacheable block, caches everything through that block, and shifts the breakpoint forward on later requests. One top-level `cache_control` field turns on this form of prompt caching, known as automatic caching.